When a workspace needs to be detached from a service account in a Claude API organization, the request names both the service account and the workspace in its path and uses `DELETE`:

```
DELETE /v1/organizations/service_accounts/{service_account_id}/workspaces/{workspace_id}
```

Only an `org:admin`-scoped OAuth access token authorizes it, since the endpoint does not take Admin API keys. This operation appears in the beta API reference as Remove Workspace From Service Account.